**Applying one model or provider variable to a whole project's background work**

To make a variable such as `ANTHROPIC_MODEL`, or a provider variable, reach all the unattended Claude Code sessions in one directory, set it among the `env` values of that project's settings. This works because settings are loaded from whichever directory a session runs in, just as they would be for a `claude` launched there with the configuration flags the session carried over. The behavior belongs to background sessions, the terminal-free conversations managed in agent view, a feature in research preview.